Trimming an agent's tools can also remove its repository skills. In Claude Managed Agents (beta), repository skills are the `SKILL.md` packages that a session discovers in the `.claude/skills` directory of a mounted GitHub repository, and discovery depends on one particular tool from the agent toolset. That tool comes enabled by default, and an agent that has it disabled loads nothing from the repository's skills directory. Before changing the toolset of an agent that needs those skills, check that the `read` tool stays enabled.